A `tool_result` with no `status` field is final in the Claude Messages API, even if its `content` says that the work has only started. A call first answered this way was never async, so a second result for it returns the 400 error "unexpected `tool_use_id` found in `tool_result` blocks". Drop that late result. To send more than one result for a call to a custom tool, answer it with a running result first:

```json
{
  "type": "tool_result",
  "tool_use_id": "toolu_example",
  "status": "running",
  "content": "Indexing started."
}
```